**Posting an `install-plugin` URL on GitHub**

The `install-plugin` URL of the Claude Code VS Code extension, which sends someone straight to installing a specific plugin, renders as plain text on GitHub. When you share it there, put the URL in a code block. For the `code-review` plugin in Anthropic's official marketplace, the Markdown looks like this:

````markdown
```text
vscode://anthropic.claude-code/install-plugin?plugin=code-review&marketplace=anthropics/claude-plugins-official
```
````